A workflow run in Claude Managed Agents (beta) executes a program that the session's agent writes to run many agents and combine their results. Although the agent is the program's author, you can guide how the run does the work. Two examples of what you can guide are how the run splits the work and what it does when an agent fails.